Asked how she checks her Claude-based wine-pairing app, its author lists seven questions from memory. Five involve rare regional dishes that once stumped it, and none is about roast chicken.

Her list is a start on an eval's input set, the examples that a Claude app is run against and graded on. Five to ten examples written off the top of the developer's head are a recognized input source, ranked below production logs and bug reports and above inputs synthesized from the codebase.

The weakness is skew: such examples usually reflect what is salient to their author rather than what is frequent. She should treat her seven as a seed and not as the whole set. A first eval aims for fifteen to a hundred inputs, and her examples can anchor synthesized variations that help fill it out.